**Exercise with solutions: removing beta headers from Claude Platform requests**

**Setup.** A Python job for a Claude Enterprise organization calls two APIs and sends each one its beta header. It flags plugins with this function:

```python
def is_credential_issue(reason: str) -> bool:
    # reason is the content_scan.reason value from a Plugins API response
    return reason == "credential-exposure"
```

**Problem 1.** Which of the two headers, `ce-plugins-2026-09-01` and `telemetry-destinations-2026-08-11`, is still required?

*Solution.* Neither. The Plugins API stopped requiring the first when it left beta on December 14, 2026. The telemetry destinations API stopped requiring the second when OpenTelemetry export left beta on December 16, 2026.

**Problem 2.** The job drops `ce-plugins-2026-09-01`. What must the request contain?

*Solution.* A valid `anthropic-version` header. A Plugins API request without the beta header has to include it.

**Problem 3.** What does the function return for a credential finding after that edit?

*Solution.* `False`. Without the beta header, `content_scan.reason` values have underscores in place of hyphens, so the response says `credential_exposure`.

**Problem 4.** A second team uses an SDK and the `ant` CLI and still sees `credential-exposure`. Can it ignore the change?

*Solution.* No. SDK and CLI releases that send the beta header get hyphens, which explains what the team sees. Its comparisons need a check before it upgrades either tool.

**Problem 5.** Make the function correct for both spellings.

```python
def is_credential_issue(reason: str) -> bool:
    return reason.replace("-", "_") == "credential_exposure"
```